**Decision guide: can the async tools tutorial client run your workload as it stands?**

Claude Managed Agents (beta, header `managed-agents-2026-04-01`) has a tutorial client for async tools, written with the Python SDK. It runs a slow custom tool named `deploy` in the background and talks to the agent meanwhile. Answer these questions before building on it.

*Could the agent call `deploy` more than once?* The program was written for exactly one `deploy` call.

*Does the session have a budget?* The program assumes that it has none.

*Can another call wait on your client?* The program expects `deploy` to be the only such call. It also skips each call's permission outcome, so use it only with tools on `always_allow`.

A yes to any of the three questions puts your workload outside what the program assumes. Three noes still leave work to do. The tutorial's `run_deploy` function is a stand-in that sleeps for 2 seconds and returns "Deployed to staging.", and your real code has to take its place. Failure handling is also yours to add, and an event stream that ends early is one case to cover.

*Will you treat the program's exit as a finished turn?* Check its idle handler first:

```python
case "session.status_idle":
    # At requires_action, a call waits on you, so keep reading
    if event.stop_reason.type != "requires_action":
        print(f"Session idle: {event.stop_reason.type}")
        break
```

Only `requires_action`, the stop reason that means a call is waiting on you, keeps the loop reading. Every other stop reason is printed and ends the loop, so the closing line can name something other than `end_turn`. An application that acts on the outcome should look at which stop reason it received.